Displaying a web search at the point in Claude's answer where it occurred relies on a placeholder: Claude for Foundation Models (beta, Swift) records each server tool call as an empty text segment in the `Transcript.Response` entry. Walk the response entries and test their segments with `claudeServerToolActivity(for:)`. Ordinary segments yield `nil`; server tool calls yield a `ClaudeServerToolActivity`.

```swift
for case .response(let entry) in session.transcript {
  for segment in entry.segments {
    if let activity = entry.claudeServerToolActivity(for: segment),
       case .webSearch(let search) = activity.content {
      print(search.query)
    }
  }
}
```